A game studio wants to host the worker for its asset-checking agent on its own machines. The lead developer's plan lists one command-line step, `ant beta:worker`, and the studio reaches Claude through its Google Cloud project.

That step has to change. The studio is on Claude Models on Google Cloud (Anthropic managed), the Anthropic-operated Claude API with Google credentials and Google Cloud Marketplace billing. The `ant` command-line tool works with this platform (latest release, 1.43.0 or later), but its `ant beta:worker` command isn't supported there.

Managed Agents itself does work on this platform, through the beta Google Cloud SDK clients such as Python's `AnthropicGoogleCloud`. Self-hosted workers are written by the developer here, and the steps for environment keys and pre-built workers don't apply. The studio replaces the command in its plan with a worker of its own.